**If I ask Claude Tag about a deal in Slack, where does the answer show up? I assumed I'd have to go look for it somewhere else.**

It arrives in the thread where you asked. A deal-state prompt for Claude Tag is simply a Slack message that you paste in the account or deal channel. Claude draws on two things, the connected CRM and the discussion in that channel. It posts progress in the thread while it works, and then posts the result in that same thread. What comes back depends on the request, for example one account's state, a pre-call brief, or a scheduled pipeline digest. The channel must have a Go-to-market connection, such as Salesforce, HubSpot or Gong, to supply the account and deal records.